Claude Opus 5.5 code isn't guaranteed to work on Claude Opus 5.6, which launched on December 21, 2026. Anthropic named edits to a conversation's system prompt, tools, or earlier messages as examples of what can break. It also noted a timing change: on Claude Opus 5.6, thinking summaries (summaries of the model's reasoning) arrive after the reasoning ends. An app that shows them live should add another progress indicator. Developers were told to work through the Claude Opus 5.6 migration checklist before switching.